To fill two hundred entries in a desktop race-timing program, a marathon organizer's developer imagines a short sandbox script that loops over runners and clicks through the form. The first request listing the sandbox as a caller came back with an `invalid_request_error`.

Computer use on the Claude Messages API is a client toolset: the `computer_toolset_20260801` entry declares Anthropic-defined member tools, and the application runs every call. On this toolset and on `browser_toolset_20260801`, the optional `allowed_callers` property accepts one value only:

```json
{
  "type": "computer_toolset_20260801",
  "allowed_callers": ["direct"]
}
```

A code execution caller such as `"code_execution_20260120"` is rejected, so programmatic tool calling isn't possible here. The model calls members directly, and several calls in one turn form a batch action that the application runs in order. Both toolsets also reject `strict: true` and `input_examples`.